Priya, a freelance web designer, signed in to Claude Code on her laptop without trouble, but her first request came back with `API Error: 403 Request not allowed`. She pays for Claude Max and assumed the login itself had gone wrong.

For someone on a Claude Pro, Max, or Ultra plan, this 403 after login calls for a check of the subscription. Priya should open claude.ai/settings and verify that her subscription is active.

A second cause is worth checking on a company network. Corporate proxies, which are servers that route an organization's outbound traffic, can interfere with API requests. If Priya is working from a client's office behind such a proxy, she should review the proxy setup in her Claude Code network configuration.